**What do I put for `audience` in an Anthropic federation rule? I guessed our SPIFFE trust domain.**

Use the audience that spiffe-helper was configured to request instead. The `audience` in the rule's `match` block is compared with the `aud` claim of the JWT-SVID, the signed token SPIRE issues to your workload, and `aud` is supplied when that token is fetched. Anthropic's SPIRE examples use `https://api.anthropic.com` on both sides. In spiffe-helper's configuration:

```text
jwt_svids = [{
    jwt_audience       = "https://api.anthropic.com"
    jwt_svid_file_name = "token"
}]
```

And in the federation rule for the Claude API:

```json
"match": {
  "subject_prefix": "spiffe://prod.example.com/ns/inference/sa/worker",
  "audience": "https://api.anthropic.com"
}
```

The trust domain shows up in the SPIFFE ID, which is the `sub` claim matched by `subject_prefix`.